**Are minor upgrades of the Anthropic Terraform provider always safe?**

*It follows semver, so I let CI pick up any new minor release. Breaking changes only come in majors, correct?*

Don't count on that. The Anthropic Terraform provider generally follows Semantic Versioning 2.0.0 conventions, but some backward-incompatible changes can ship in a minor version. The provider is also in beta, so resource types and their arguments can change in ways that require you to update your configuration. Commit your lock file, which records the provider release that your configuration uses. With the lock file committed, you choose when to take a new release.